The Oak National Academy plugin for Claude lists seven included components: `audit-sequence`, `find-misconceptions`, `oak-accessibility`, `oak-curriculum-principles`, `oak-curriculum-principles-mcp-enabled`, `misconception-miner` and `sequencing-auditor`. The plugin's page in the Claude marketplace on claude.com shows them under the heading "What's included", each with a short description of what it does and when to use it.